Before a team moves a workload from Amazon Bedrock to Claude Platform on AWS, where Anthropic operates the stack and AWS Marketplace handles billing, it may want to know how the new platform is priced. The Claude Platform on AWS portion of Anthropic's pricing page (platform.claude.com/docs/en/about-claude/pricing) covers that question. Any discount negotiated for Bedrock does not transfer automatically. The term to look for on that page is Claude Consumption Unit rates.